**Memo to the billing operations lead: wrong-customer charges versus refresh outages**

You asked whether a software bug could put one customer's Claude usage on another customer's bill. We use Linked billing, part of the Claude Platform OAuth beta, and under its default the answer is yes.

That default is called operator-only authentication. Our operator service account names a customer's user profile, sets `bill_to: "user_profile"` in `billing_policy`, and the customer is billed. The customer's own OAuth access token plays no part, so billing carries on after that token expires. The weakness is that a bug that names the wrong profile can charge the wrong customer.

We can turn the default off once every customer's requests use their own access token. From then on, only a customer's own token can bill them, which removes the wrong-profile risk. In exchange, all customer traffic relies on token refreshes. If refreshes stop, for example because someone turns off **Offline access** or clears the app's default workspace, requests fail for every customer as each access token runs out.

Three points affect your team after the switch, whose API name is `disable_operator_only_auth`:

- The service account can still manage user profiles, and requests that we pay for ourselves go through as before.
- A request sent by the service account alone with `bill_to: "user_profile"` for a linked customer is refused with `403 user_profile_not_billable`.
- That customer's status stays **Linked** during those refusals. If a customer reports failures, the status won't explain them, so ask engineering to search the logs for the error.

My proposal is to leave the default on until the last customer has moved to their own token, and then to decide.